An architecture firm's developer has an agent exporting drawings from design software on a large monitor. Her screenshots fit the model's usual size limits, and she wonders whether they will remain acceptable as the session collects dozens of them.

On the Claude API, a request carrying more than 20 images faces a stricter limit on the width and height of each image. A loop built on the computer use tool accumulates screenshots in its history, so it can cross that count. Screenshots of 1920x1080 or smaller fit the stricter limit.

If hers exceed it, she should resize them before they are first sent. If her loop prunes, meaning it removes older screenshots, she can instead prune often enough that each request holds 20 or fewer images. Pruning is best avoided on models with preserved thinking, where it invalidates later thinking.